Kenji wants his coding agent to feel instant, so it downloads every instruction file from every server at connection time. One server operator complains that each new user triggers thousands of reads for files that nobody opens.

SEP-2640, the MCP Skills Extension proposal (created 2026-04-23, status Final), prohibits this prefetching. Hosts, the applications that load skills (directories of agent instructions built around a `SKILL.md`), MUST NOT retrieve a skill's files ahead of need, whether on connection, on listing, or at approval. A `SKILL.md` is fetched when the skill is loaded, and a supporting file is fetched when it is read. A server may publish many skills with many files each, and fetching them all would impose load proportional to the catalog rather than to use. Kenji can build his registry of names and descriptions from the `frontmatter` in the `skills/list` response alone.